Before an eligible Claude Enterprise organization can pull Claude Academy enrollments into its own systems through the Admin API, someone has to create a key for that purpose. That person is the organization's primary owner. The primary owner creates an Admin API key and gives it the new permission that Anthropic introduced for these records, which is named `read:academy`.